An application that normally points Claude at PDFs by web address needs an extra step to learn their token size: download the file and encode its bytes as base64. The same encoding is needed when the usual request uses a `file` source. The reason is that token counting (`/v1/messages/count_tokens`) doesn't support `url` or `file` document sources and answers them with an `invalid_request_error`. The encoded PDF is held to the Messages API's PDF requirements.